**`tool_use_id` and `is_error` in the orchestrator's replies**

`tool_use_id` links each `tool_result` to the `tool_use` block it answers, and `is_error` marks failure. The main loop of Anthropic's Python orchestration mode example for the Claude API builds one such result per call, including calls it never executed, and sends them together as a single user message. A response stopped at `max_tokens` has every call answered "cut off at max_tokens, so not run"; an unrecognized name gets `unknown tool: <name>`. Both set `is_error` to true.

```python
tool_results.append({
    "type": "tool_result",
    "tool_use_id": block.id,
    "content": output,
    "is_error": is_error,
})
```